**Why a fallback value is worse than a crash in an eval script**

Filling a missing field with a default lets a broken eval of a Claude application look healthy. Compare two Python lines that read the cost from `row`, the result of a successful case:

```python
cost = row.get("cost_usd", 0.0)  # hides the gap
cost = row["cost_usd"]           # raises when the field is absent
```

The first records a zero that nobody measured. The second halts before any row is written, which is the desired outcome for a required field. Runner behavior of this kind is called failing loud.